EDEN-Immunogenicity, one of two capabilities in the EDEN by Basecamp Research connector for Claude, prioritises vaccine targets by predicting the probability that a protein-coding antigen will trigger an immune response. Basecamp Research makes a claim about the time this saves: it says the capability "Reduces weeks of empirical target selection to a single workflow." That statement is the company's own, and the connector is for research use only.